Microsoft Foundry (hosted on Azure) offers fallback credit for four models: Claude Opus 5.5, Claude Opus 5, Claude Sonnet 5.6 and Claude Sonnet 5.5. Support is in beta and limited to the Messages API. Fallback credit applies when one model refuses a request and your own code retries it on another model. The refusal returns a `fallback_credit_token`, and a retry that carries the token is billed as if the conversation had been on the second model from the start.